**Who validates user tokens in front of an agent**

Requests that reach a self-hosted agent should arrive pre-authenticated, and the agent itself should not be the component checking user tokens. For example, a site builder or email agent made with the Claude Agent SDK exposes an HTTP or WebSocket port on its container, and callers should be verified before their traffic reaches that port. The component that does this verification is a gateway deployed ahead of the agent container.